# Timeline of a customer-initiated Zoom Cobrowse session

This sequence follows the example code in the Cobrowse SDK get-started guide that ships with the Zoom plugin in Anthropic's `knowledge-work-plugins` repository. The Zoom Cobrowse SDK adds collaborative browsing to a website.

**Page load.** The customer's browser loads the SDK through a script tag:

```html
<script src="https://cobrowse.zoom.us/sdk.js"></script>
```

**Button click.** The customer presses a button labeled "Start Support Session", which runs the page's `startCobrowse()` function.

**Token request.** That function fetches `/api/cobrowse-token` from the site's own token server to get a JWT (JSON Web Token).

**Token lifetime.** In the example server function `generateCobrowseToken(userId, userName, roleType)`, the one-hour clock starts when the token is created:

```javascript
const iat = Math.floor(Date.now() / 1000);
const exp = iat + 3600; // 1 hour
```

Here `iat` is the current time in seconds, and `exp` falls 3600 seconds later. An `iat` of 1700000000, for instance, gives an `exp` of 1700003600.

**Session start.** With the token in hand, the page creates the SDK object and opens the session:

```javascript
const cobrowse = new ZoomCobrowse({
  sdkKey: 'YOUR_SDK_KEY',
  token: token.jwt
});

const session = await cobrowse.startSession();
```

**PIN display.** The returned session object has a `pin` value. The example shows `session.pin` to the customer in an alert, and the same PIN is placed in the URL through which the agent joins.

**Later work.** Once this basic flow is integrated, the guide names three follow-up tasks: configuring privacy masking, setting up annotations, and implementing Bring Your Own PIN.